The mascot of a budgeting app is Penny, a thrifty owl who chats with users through Claude. Testers report that she sounds wry in one session and like a generic help desk in the next. The developer files this under tone and assumes that consistency techniques only concern things like JSON keys and report layouts.

Keeping Claude in character is in fact one of Claude Platform's prompting techniques for more consistent output, alongside specifying a format, constraining with examples, using retrieval and chaining prompts. It applies to role-based applications, where a consistent character requires deliberate prompting. Two steps make it up. First, define Penny's role and personality in the system prompt, with details of her background, traits and quirks. Second, list common scenarios and the responses expected of her, so that Claude can handle diverse situations without breaking character.